An owner may want report data from a tool outside the connectors that report-builder names, which the skill calls "the tested paths, not a wall." In Anthropic's Small Business plugin, such a tool can still be added: the connector directory is searched first, Zapier is the route when that finds nothing, and coding by hand against a raw API is ruled out. The newly connected tool then behaves as one more optional connector, subject to the same approval gates. Claude offers this through `build-connector`.